**Q: Can someone paste a working curl for creating a Claude Tag Bundle? Smallest version possible, please.**

This call to the beta Create Bundle endpoint of the Claude Tag API sends only the required `display_name`:

```bash
curl https://api.anthropic.com/v1/organizations/claude_tag/bundles \
    -H 'Content-Type: application/json' \
    -H 'anthropic-version: 2026-10-21' \
    -H 'anthropic-beta: experimental-claude-tag-2026-10-21' \
    -H "Authorization: Bearer $ANTHROPIC_API_KEY" \
    -d '{
          "display_name": "display_name"
        }'
```

Replace the placeholder value with the name you want. The `anthropic-beta` value is mandatory, and the key must be a scoped API key bound at the organization level with the `write:claude_tag` scope. The resulting Bundle, a named set of access for Claude in Slack, grants nothing and is attached to nothing. Running the command twice creates two Bundles.